In the Claude desktop app, an old local Code session may remain listed yet refuse to resume, while cloud sessions and SSH sessions to other hosts keep working. Connecting over SSH to your own machine is refused too, since that counts as a session on the device. This is how Claude Desktop v1.37937.0 or later behaves when an organization's managed settings have `disableDesktopLocalSessions` set to `true`.